Two kinds of recipient get user data, prompts, and completions when the inference provider is Amazon Bedrock or Google Cloud's Agent Platform: the cloud service provider itself, and whichever remote MCP servers the organization has decided to set up. Anthropic can see a model's prompts and responses in one case, when data sharing has been enabled for that Claude model on Google Cloud's Agent Platform. This transmission pattern describes Claude Desktop on third-party (3P), the deployment mode that sends all model inference through a provider the organization configures.